# Code review: summarizing Office agent `agent.query` spans in Python

A teammate wrote this function for spans that Office agents export to our custom OpenTelemetry collector. `attrs` is a plain dictionary of one `agent.query` span's attributes. The code must serve a Claude.ai Enterprise (OAuth) deployment and an Amazon Bedrock deployment.

```python
def summarize(attrs):
    return {
        "user": attrs["user.email"],
        "org": attrs["organization.id"],
        "files": attrs["file.upload.count"],
        "prompt": attrs["user.message"],
    }
```

**Comment 1: this raises `KeyError` on Bedrock.** `user.email` and `organization.id` are claude.ai-only, as are `user.account_uuid`, `user.bucket` (SHA-256 of the email, mod 30), `org.rate_limit_tier` and `org.type`. They are populated only for Claude account sign-ins. On Bedrock, Vertex AI and gateway deployments the keys are omitted, not set to null.

**Comment 2: the same applies to attachments.** `file.upload.count`, `file.upload.total_bytes`, `file.upload.image_count`, `file.upload.document_count` and `file.upload.other_count` are claude.ai-only too. Don't default them to 0 on Bedrock, since a missing key there is not a measured count.

**Comment 3: one span is not the whole audit record.** A user turn produces a parent/child tree of up to five span types, and the audit payload is the set of attributes marked [content], which hold user-generated data. `user.message` and `document.url` are [content] on the root span, but tool inputs and outputs sit on the `agent.tool_execution` spans, so this function should be labeled a turn summary.

Suggested revision:

```python
def summarize(attrs):
    return {
        "user": attrs.get("user.email"),
        "org": attrs.get("organization.id"),
        "session": attrs.get("session.id"),
        "document": attrs.get("document.url"),
        "files": attrs.get("file.upload.count"),
        "bytes": attrs.get("file.upload.total_bytes"),
        "prompt": attrs.get("user.message"),
    }
```